An operations developer named Idris built a dashboard showing the history of an agent's notes on Amazon Bedrock. He wrapped each fetch in error handling, expecting blanked-out entries to fail. Instead the fetch works and his page crashes when it tries to display an empty file path.

This is the defined behavior of redacted memory versions in the beta memory store API of Claude on Amazon Bedrock. A memory version is one entry in a memory's history. When a version has been redacted, retrieving it succeeds, and four of its fields are `null`: `content`, `path`, `content_size_bytes`, and `content_sha256`.

Idris should stop relying on an error and let his dashboard accept `null` in those four fields. To label an entry as redacted, he reads `redacted_at` on the returned `BetaManagedAgentsBedrockMemoryVersion` object.